Writing a small admin tool, Tomás adds a form field where a colleague names the bucket that the Claude API should verify and make available. He wonders what value the field needs and how to validate it. The tool calls Activate External Storage, a beta Claude API method for External Storage, meaning a bucket in the organization's own cloud account. It has a single path parameter, the string `external_storage_id`:

```
POST /v1/organizations/external_storage/{external_storage_id}/activate
```

The value is the External Storage ID, which starts with `estrg_`, for example `estrg_01SDCCSbTxrXDpWc1phhtcfK`. Tomás should allow for one exception. Through Claude Platform on AWS, storage whose `provider_config.type` is `aws` is identified by its bucket ARN instead, so a rule that demands the `estrg_` prefix would wrongly reject those IDs.